**I'd like limited network access for my Claude Managed Agents cloud environment, but package managers and MCP servers should still be allowed. Is that an agent setting? I'm using Ruby.**

It's set on the environment, not the agent. Network access for a cloud environment goes in the `networking` hash inside `config`. Set its `type` to `"limited"`, then switch on the two allowances with `allow_package_managers: true` and `allow_mcp_servers: true`:

```ruby
environment = client.beta.environments.create(
  name: "my-dev-env",
  config: {
    type: "cloud",
    networking: {
      type: "limited",
      allow_package_managers: true,
      allow_mcp_servers: true
    }
  }
)
```

The agent object carries different settings: `model`, `system_` and `tools`. A session brings the two together when you pass it `agent:` and `environment_id: environment.id`.